**Claude searched for a tool with the tool search tool and then called it. What goes into my next request?**

Three things go into the follow-up request to the Claude API. First, append the assistant message exactly as you received it, with its `server_tool_use` block (Claude's search call) and its `tool_search_tool_result` block (the search results) left intact. Second, run the discovered tool and put its `tool_result` in a user message. Third, send the same `tools` array as before, meaning the tool search tool plus the full definition of every tool marked `defer_loading: true`. Deferring a tool keeps it out of the context window until Claude discovers it, but the definition still travels with every request, including after the search has finished.